**How do I listen for meeting events in Zoom's web SDK?**

Use the mechanism that matches your view. The Zoom Meeting SDK for Web offers two integration options, and the `zoom-meeting-sdk-web` skill from the partner-built Zoom plugin in the `anthropics/knowledge-work-plugins` repository assigns each its own event method. In Client View, the full-page option built around the `ZoomMtg` object, events are handled with `inMeetingServiceListener()`. In Component View, the embeddable option whose client comes from `ZoomMtgEmbedded.createClient()`, events are handled with the `on()` and `off()` pair. Event code written for one view therefore has to be rewritten with the other view's methods when you switch between them.